**Two values every Google managed client needs**

A Google Cloud project ID and a region are requested by every route to Claude covered here on the Google managed service: Claude Code, Claude Desktop and the SDK clients. Keep both at hand after setup. When the goal is to call Claude from your own program on Agent Platform, install an SDK and make the request with its `AnthropicVertex` client.